# Acceptance criteria: connector sign-up with Claude (beta)

These criteria cover part of a feature that lets new users sign up with Claude while adding our connector. Signing in with Claude is a Beta Service, so parameters and behavior can change.

**Environment**

- A test server exists: a copy of the connector and its authorization server that our listing doesn't use.
- The test server is configured with the client ID of a separate test OAuth app in the Claude Console.
- The test app matches the main app's client type and setup, except that it registers the test server's redirect URI. Publishing it isn't necessary.
- Where an app's **Who can link** setting on the **Settings** tab shows **Test users only**, our test users have been added to it.

**Listing**

- The connector is remote, and **Authentication requirement** is **Always required**.
- Claude displays no form, such as a region picker or a server URL field, before the connector connects.

**Behavior**

1. Given a logged-out person and a request from Claude that contains `idp_hint=claude`, the server signs the person in with Claude and doesn't show our login form. The parameter means that they clicked **Continue with Claude** in Claude's dialog box.
2. Given a logged-out person and a request without the parameter, as **Use a different login** produces, the server shows our login page.
3. The handler has no separate branch for the Connectors Directory and for chat suggestions. Both display the dialog box, and Claude's request is identical from each place that does.